Which thinking gets invalidated after a faulty history swap depends on the mistake. When summarized messages were never removed, the loss covers thinking inside them and thinking that comes after them. When the summary block is missing from a request, the loss covers thinking since the swap, plus older thinking unless the application resends the full history. Both outcomes apply to on-demand compaction in the Claude API (beta header `compact-2026-09-04`) on models with preserved thinking.